**Q: After upgrading Claude Code, a server from our `managed-mcp.json` started loading even though it isn't in `allowedMcpServers`. Isn't the allowlist supposed to block that?**

It used to filter such servers out, but Claude Code 2.1.259 (September 2, 2026) changed the scope of the setting. That release made `allowedMcpServers` govern only the MCP (Model Context Protocol) servers that users add. A literal `managed-mcp.json` server that your allowlist previously filtered out therefore loads on upgrade.

To keep that server off, use `deniedMcpServers`. If you have machines that are still on a version before 2.1.259, compare `managed-mcp.json` with your allowlist ahead of the upgrade, and use `deniedMcpServers` for any server you were excluding simply by leaving it off the allowlist.